A handoff document for a model-train layout planner has one unfinished heading: "Security owner." The departing developer moved the Claude agent's commands onto the company's server and can't decide whether to write "us" or "Anthropic."

Neither word is accurate alone. The planner uses self-hosted sandboxes in Claude Managed Agents, a beta feature that requires the `managed-agents-2026-04-01` header, and the security model for self-hosted sandbox environments is a shared responsibility model.

The document can describe where each part runs. The company's worker process executes tool calls on infrastructure that the company controls. Claude runs on Anthropic's side, and tool inputs and outputs still flow there so the model can receive results. Anthropic stores skills and memory stores, while the sandbox holds a copy for the session. Under the heading, the developer writes "Shared responsibility."